# How to Reconcile a Control Account to Its Subledger

This procedure follows the reconciliation skill in the finance plugin of Anthropic's anthropics/knowledge-work-plugins repository, which accepts the arguments `<account> [period]`. A GL-to-subledger reconciliation compares the general ledger (GL) control account balance with the detailed subledger balance.

## Choose the matching report

| GL control account | Detail to compare against |
|---|---|
| Accounts receivable | AR subledger aging |
| Accounts payable | AP subledger aging |
| Fixed assets | Fixed asset register |
| Inventory | Inventory valuation report |
| Prepaid expenses | Prepaid amortization schedule |
| Accrued liabilities | Accrual detail schedules |

## Work through four steps

1. Pull the GL balance for the control account as of period end.
2. Pull the subledger trial balance or detail report as of that same date.
3. Compare the two totals. They should match if posting is real-time.
4. Investigate any difference, looking at posting timing, manual entries that are not reflected, and interface errors.

## Check the usual causes

When the totals disagree, the skill names five common explanations:

- A manual journal entry was posted to the control account but is not reflected in the subledger.
- Subledger transactions have not yet been interfaced to the GL.
- Batch posting created a timing difference.
- A reclassification entry was made in the GL with no subledger adjustment.
- A system interface error or failed posting occurred.

## Get a review before sign-off

The skill helps with the workflow and does not provide financial advice. Qualified financial professionals should review every reconciliation before it is signed off.